**Tool results get cleared, but the call arguments stay. Is that fixed behavior?**

*I use context editing on the Claude API. My `send_email` tool returns a one-line result, while the long bodies Claude passed in are still in the history.*

You can change it. The `clear_tool_uses_20250919` strategy clears old tool results, and it accepts an optional `clear_tool_inputs: true` that also clears the parameters of the `tool_use` blocks:

```json
{
  "context_management": {
    "edits": [
      {"type": "clear_tool_uses_20250919", "clear_tool_inputs": true}
    ]
  }
}
```

Context editing is in beta, so keep calling `client.beta.messages.*` with `context-management-2025-06-27`. The cleared inputs are removed, not summarized. Claude Opus 5.6 and Claude Sonnet 5.6 aren't warned before tool results are cleared, so test that they save needed details to memory, or use `exclude_tools`.